**Q: `/claude-api latency-optimize` mentioned running a prompt audit on my system prompt, but I never got the big report or a diff. Did it fail?**

It worked as designed. Where the prompt text itself is what could shorten the wait, the latency workflow runs `/claude-api prompt-audit` in a limited, read-only way. It borrows the audit's pattern tables and its keep list as the reference for spotting instructions that are dated, repeated or contradictory.

Three parts are deliberately left out: the audit's billed checks, its full report and its diff. You also aren't asked any questions for this step. The findings are folded briefly into the latency answer, each giving the location, the pattern matched and the suggested edit.